Where do the containers come from? A developer at a pottery-supplies shop is filling in settings to reach the shop's catalog server from claude.ai and has two image addresses left to enter. For a Claude Enterprise MCP tunnel on Docker Compose, `.env` points by default at Anthropic's public registry:

```bash
PROXY_IMAGE=us-docker.pkg.dev/anthropic-public-registry/images/tunnel-gateway@<gateway-digest>
TUNNEL_CLIENT_IMAGE=us-docker.pkg.dev/anthropic-public-registry/images/tunnel-client@<client-digest>
```

`tunnel-gateway` is the proxy's image. She replaces each placeholder with a digest, starting with `sha256:`, taken from the MCP tunnel releases page. She avoids taking digests from the registry, because older signed releases also pass the signature check, which she runs with cosign 3 or later before installing.

Had the shop copied the release to a private registry, both variables would hold the addresses of those copies in place of the defaults.